**A new file or folder vanishes when a sandboxed command ends in Claude Code**

You might create an entry in a project and find it gone or renamed after one of Claude's sandboxed shell commands completes. Check its name. Claude Code's Bash sandboxing, the feature that restricts where Claude's commands write and which hosts they reach, can lead to renaming or deleting new entries called `HEAD`, `objects`, or `refs`, even yours. Entries with these names can give a folder the appearance of a bare git repository. Claude Code can also remove a newly made `.git` file or a new `.git` folder with nothing in it.